Teachers using a worksheet generator notice that the latest release sets nearly every word problem in a bakery, with the same sentence rhythm. The developer is puzzled, because the Claude prompt behind it beat the previous one in most head-to-head judgments.

This is cross-case mode collapse: outputs for different inputs converging on one style. A per-case pairwise judge, which sees one input and two candidate outputs at a time, structurally cannot detect it. Each bakery problem can still score "better than baseline" when viewed alone.

When a Claude app carries this risk, pair the judge with a programmatic or set-level diversity metric, one that looks across the outputs together. Here the developer could count distinct settings and opening phrases over the whole worksheet set and report that figure next to the win rate.